**Questions and Answers: Recall Under Policy in Minutes Conversation Memory**

Minutes Conversation Memory is a Claude marketplace plugin that stores transcribed conversations locally and lets AI agents query them. Its listing repeatedly uses the term "policy-authorized," meaning material that the access policy permits an agent to use.

**Can meetings be queried from within Minutes itself?**
Yes. A native chat panel recalls policy-authorized meetings and streams its replies token by token. The search behind it is read-only and bound by policy.

**Why might a meeting be missing from an agent's results?**
One possible reason is that the meeting is restricted. Restricted meetings are excluded from agent results by default.

**What does it take to reach a restricted meeting?**
Explicit access needs a trusted launch policy, a request made per call, and a durable audit record. The three conditions are required together.

**How are answers about relationships across meetings produced?**
Minutes rebuilds them from snapshots that are bounded, live and policy-authorized.

**Why do some insight or annotation reads return a failure?**
Compatibility-only reads of derived insights and annotations still fail explicitly. The stated condition for lifting this is that their source provenance can be revalidated.

**Does asking a cloud agent about a meeting send the recording?**
The listing says no: Minutes never uploads audio. Meeting text goes off the device only when the user explicitly sends policy-authorized context to a connected cloud agent or summarizer.